Which Claude model serves a request determines how far a prompt cache loss spreads after you adjust how the model reasons. If the model renders its thinking configuration before tools and system, new thinking parameters invalidate all three Claude API cache levels. On other models the messages level is still always invalidated. The effort level works similarly: a new value can invalidate messages, and on some models tools and system too. That value is `output_config.effort`, and writing out its default counts the same as leaving it unset.